`/v1/skills` is the Skills API path for uploading custom Agent Skills, and a Skill uploaded there gets no automated content scan. The same holds when the upload is made from the Claude Console. Skill content scanning, the security check that Claude Enterprise organizations can enable for claude.ai and Claude Cowork, doesn't extend to the Claude API. An organization deploying Skills on the API should rely on the manual Skill review checklist and on version pinning.